**OQL and systematic search with OpenAlex**

OQL is the query language of OpenAlex, the open index of scholarly research. When a user of the OpenAlex connector asks for a systematic search, Claude writes the query in OQL. It then previews the result count and a sample of results, and tightens the query. The last step is handing the user the exact query, which the user can reproduce or cite.